**Filling in a blank on the team wiki**

An engineer documenting a telescope-rental chatbot for the team wiki has described how the company's own key protects the data Anthropic stores. One heading is still empty: "Cryptographic standards." He is tempted to fill it from forum posts and guesswork.

Anthropic has a document for that heading. The feature is customer-managed encryption keys (CMEK), in which a key in AWS KMS, Google Cloud KMS or Azure Key Vault wraps the data keys that encrypt stored data. For cryptographic standards such as FIPS, Anthropic provides a CMEK whitepaper in its Trust Center at https://trust.anthropic.com/resources.

The engineer can look for the whitepaper there, take the details on standards from it, and link the Trust Center address under the heading.